**Q: I've used scVI plenty but not scANVI. Is there a preferred way to get started with it?**

The recommended route in the scRNA-seq integration reference of the scvi-tools skill in Anthropic's bio-research plugin is to initialize scANVI, the extension of scVI that uses cell type labels, from a trained scVI model. You train scVI first with `max_epochs=200`, convert it with `from_scvi_model`, and fine-tune:

```python
scvi.model.SCVI.setup_anndata(adata, layer="counts", batch_key="batch")
scvi_model = scvi.model.SCVI(adata, n_latent=30)
scvi_model.train(max_epochs=200)

scanvi_model = scvi.model.SCANVI.from_scvi_model(
    scvi_model,
    labels_key="cell_type",
    unlabeled_category="Unknown"
)

scanvi_model.train(max_epochs=50)
```

The `unlabeled_category="Unknown"` argument is there for partially labeled data. The reference notes that fine-tuning needs fewer epochs, and its example uses `max_epochs=50` for that step.